**Recognizing a user profile response**

A Claude API response body containing `"type": "user_profile"` describes an entity that a platform serves, such as an end-user of its product. In the example 200 response it carries an `id`, a `name`, an `access_type`, the timestamps `created_at` and `updated_at`, the pair `enforcement_status` and `enforcement_actions`, plus `external_user_details`, `metadata` and `programs`. This is the `UserProfile` object, and it is what comes back from Update User Profile (`POST /v1/user_profiles/{user_profile_id}`). An excerpt:

```json
{
  "id": "uprof_011CZkZCu8hGbp5mYRQgUmz9",
  "access_type": "application",
  "enforcement_status": "unrestricted",
  "type": "user_profile"
}
```